Priya has inherited an ActiveCampaign account from a colleague who left the software company where she works. Dozens of automatic email flows are running, and she wants to know which ones deserve a look first.

The ActiveCampaign plugin for Claude has a slash command for that review:

```
/automation-audit
```

It reviews active automations and surfaces the ones worth attention. The review covers entered/completed counts, likely drop-off, stale workflows and recommendations. Two details of scope matter to Priya. The command looks at automations that are active, and the plugin listing describes the drop-off that it surfaces as "likely" drop-off. With counts, stale workflows and recommendations in one review, she has a basis for choosing which inherited flows to examine.